**I'm new to Claude Managed Agents. Once my GitHub repo is attached to a session, which directory does it end up in? Can I choose?**

By default, a `github_repository` session resource is cloned to `/workspace/<repo-name>`. For `https://github.com/owner/repo`, the code lands in `/workspace/repo`. To put it somewhere else, set the optional `mount_path` field, which is the path in the session container where the repository will be cloned. This Python entry for the `resources` list of `client.beta.sessions.create()` overrides the default:

```python
{
    "type": "github_repository",
    "url": "https://github.com/owner/repo",
    "authorization_token": os.environ["GITHUB_TOKEN"],
    "mount_path": "/workspace/app",
}
```

With that entry, Claude Managed Agents clones the repository into `/workspace/app`.